**The Feature Risk Assessment: Purpose and Limits**

The `feature-risk-assessment` skill belongs to the product-legal plugin in Anthropic's claude-for-legal repository on GitHub. The plugin's launch review is a broad check of a release. This skill goes deeper on a single feature or product area when one issue needs more than a line item.

Its output is a standalone document of 2-4 pages. The skill describes that document as "Not a slide deck, not a memo to file — a decision document someone reads and then decides."

Three stated limits define the skill's scope. First, it does not assess every feature, since most features get a launch review and nothing more. Second, it does not make the decision. The assessment frames the choice, and someone with authority picks an option. Third, it does not perform quantitative risk modeling. The analysis is qualitative, and where a company has a formal risk framework with numbers, the skill says to use that framework.

The instructions for closing the document follow the same division of labor. Claude is told to end with a next-steps decision tree, a list of paths the lawyer can take next, as defined under `## Outputs` in the plugin's CLAUDE.md configuration file. The tree has five default branches:

1. Draft the X
2. Escalate
3. Get more facts
4. Watch and wait
5. Something else

These defaults are "a starting point, not a lock-in," so Claude is told to customize them to the assessment it has just produced. In the skill's words, "The tree is the output; the lawyer picks."